**Adding Claude calls to a service that already authenticates with Azure Identity**

Consider an AKS (Azure Kubernetes Service) service that uses the Azure Identity client library and is gaining a Claude API integration. Writing a form POST to Microsoft Entra's token endpoint would repeat what the library does, since it reads `AZURE_TENANT_ID`, `AZURE_CLIENT_ID` and `AZURE_FEDERATED_TOKEN_FILE` and performs the Entra exchange itself. Have the Anthropic SDK's `identity_token_provider` option (so named in Python) supply a token for the scope `api://<APP_ID>/.default`, built from the audience app registration's client ID, and get that token from `DefaultAzureCredential`.